A security analyst at a hospital system is filling in a spreadsheet with one row for each way that staff use Claude, and he has been guessing which rows fall under the hospital's HIPAA setting on Claude Enterprise.

If the hospital has the unified HIPAA configuration, the list is fixed. It includes chat, Claude Code (local mode), Cowork (local mode), unified Claude, Claude Code cloud sessions, scheduled tasks that run in the cloud, and Remote Control. "(local mode)" means a local session instead of one that runs in the cloud. One row needs a "no": Cowork in the cloud outside unified Claude isn't included.

The analyst should add a note to the included rows as well, because the unified HIPAA configuration restricts features in these products. The configuration is for organizations that handle protected health information and have a Business Associate Agreement with Anthropic.